**Reference notes: Claude products and resources named for healthcare teams**

Each entry gives a name that appears on Anthropic's healthcare solutions page for Claude, together with what is said about it and by whom.

**Claude for Enterprise and the Claude Platform.** Anthropic names these as the two ways healthcare customers can access Claude.

**Sample skills.** Anthropic provides them as a starting point for customizing workflows. The customization draws on an organization's own policies, data and use cases.

**Claude's Agent SDK.** Dr. Thomas Kelly, Co-Founder and CEO of Heidi Health, says it "has unlocked a step-change in how we operate." The change he describes is the conversion of rigid research processes into adaptive, compliant agents that scale across Heidi Health.

**Claude Code.** Kelly also says this product streamlines Heidi Health's end-to-end development workflow. The results he reports are faster execution, better alignment and a significant uplift in overall team productivity.

**Claude in daily workflows.** A second executive comments on speed without naming a specific product. David Zito, President Performance Services at Premier, says Claude deals accurately and securely with the complex healthcare workflows his teams face every day. He reports effects on two groups: Premier's engineers are shipping faster, and its consultants are delivering insights with unprecedented speed. Zito ties this to scale: "When you're serving 4,400+ healthcare organizations, that combination of capability and velocity is critical."